**Q: I never set effort in my requests. If I switch from Claude Sonnet 4.6 to Claude Sonnet 5.6, do I get the same setting?**

You don't, because the default differs by model. Effort is the parameter that steers adaptive thinking, the mode in which the model chooses how much to think. On the Claude API its defaults are:

| Model | Default effort |
| :--- | :--- |
| Claude Sonnet 4.6 | `high` |
| Claude Fable 5.2 | `high` |
| Claude Opus 5.6 | `medium` |
| Claude Sonnet 5.6 | `medium` |
| Claude Haiku 5.5 | `medium` |

Requests that leave effort unset therefore run at `high` on Claude Sonnet 4.6 and at `medium` on Claude Sonnet 5.6. Set the parameter explicitly if you want to choose the level yourself.